Daniel leads a search team whose AWS account denies one of the models the company offers. His developers select that model anyway and get answers, and he can't see where those requests were served.

The explanation is failover in the Claude apps gateway. His team's upstream, an inference destination in `gateway.yaml`, is `bedrock-search` with `groups: [search-eng]`, and it is followed by `bedrock-shared`, which has no `groups` list and is open to all developers. When a team's upstream denies the requested model with a `403` of the kind that fails over, the gateway tries the next upstream that is open to that team's developers and serves the model. For `search-eng`, that is `bedrock-shared`, provided it serves the model.

An upstream restricted to groups the developer isn't in, such as one with `groups: [payments-eng]`, is never tried. The `groups` key needs Claude Code v2.1.314 or later on every gateway replica.